The sidebar of the Claude app for iOS and Android is where a mobile user goes to hand Claude a task, while someone on the web begins a session from the claude.ai home screen. These are the mobile and web entry points to Claude Cowork, which Anthropic began rolling out in beta with its July 7, 2026 announcement.